**A header that disappears from a plugin download**

If a header listed on a Claude Code marketplace entry is absent when the plugin archive is downloaded, it may belong to a class that catalog entries are not permitted to set: headers for request routing or identity. Claude Code drops those at download time. Validation surfaces the problem at the Warning level rather than as an Error, so it is worth reading the warnings from `claude plugin validate` on the `marketplace.json` file. The finding names the header and points to its key under `plugins[i].headers`.